**Listing agent versions on Claude Platform on AWS: same URL and API key?**

*I assumed I could reuse my `api.anthropic.com` curl command with the bearer key. We're on Claude Platform on AWS.*

The request for List Agent Versions (beta, Managed Agents) is built differently on Claude Platform on AWS. It goes to a regional `aws-external-anthropic` host, curl signs it with `--aws-sigv4` using your AWS credentials in `--user`, and it adds a session token header and a workspace header:

```bash
curl https://aws-external-anthropic.$AWS_REGION.api.aws/v1/agents/$AGENT_ID/versions \
    -H 'anthropic-version: 2026-10-21' \
    -H 'anthropic-beta: managed-agents-2026-04-01' \
    --aws-sigv4 "aws:amz:$AWS_REGION:aws-external-anthropic" \
    --user "$AWS_ACCESS_KEY_ID:$AWS_SECRET_ACCESS_KEY" \
    -H "x-amz-security-token: $AWS_SESSION_TOKEN" \
    -H "anthropic-workspace-id: $ANTHROPIC_AWS_WORKSPACE_ID"
```

`$AWS_REGION` appears twice, once in the hostname and once in the signing string.